A budget analyst at an online retailer sees one monthly figure for the developers' AI coding tool and cannot tell what drives it. He asks which numbers would break the figure down. The Claude Code ROI Measurement Guide (anthropics/claude-code-monitoring-guide on GitHub), which explains how to measure return on investment for Claude Code, lists two groups of tracked metrics that apply. The cost metrics are total spend, cost per session and cost by model. The token usage metrics are input/output tokens and cache efficiency. Total spend gives the analyst the overall amount, while cost per session and cost by model divide it by working session and by the model used. To collect these numbers, the engineering team follows the guide's telemetry setup, a Prometheus and OpenTelemetry configuration.